**Briefing: two ways the Opsera DevSecOps plugin checks code for security issues**

*Subject.* Opsera DevSecOps appears in the Claude plugin marketplace on claude.com, where its listing calls it an AI-powered DevSecOps agent. Its stated job is to analyze a codebase for security vulnerabilities, architectural risks and compliance gaps. This briefing covers two of its security checks and its statement on data.

*The scan on request.* A developer runs `/security-scan` to look for vulnerabilities and secrets across the codebase. The plugin's security scanning covers four areas:

- SAST, or static application security testing, which analyzes code without executing it
- container security
- infrastructure-as-code checks
- secret detection

*The automatic gate.* A pre-commit security gate is also part of the plugin. It runs on its own before git commits and scans staged changes, the edits selected for the upcoming commit. Commits with critical or high-severity issues are blocked.

*How the two differ.* Scope and trigger separate them. The `/security-scan` command is run by the user and works across the codebase, whereas the gate starts automatically and examines what has been staged. The gate can also stop an action, the commit, when it finds issues at the critical or high level.

*Data handling.* According to the listing, no source code is transmitted. The listing adds that the only thing reported to the Opsera analytics dashboard is anonymous usage metadata.